An IT administrator named Kwame collects the text of Claude artifacts for his organization's compliance team by asking colleagues to copy it and paste it into an email. The routine is slow, and he is never certain which version of an artifact each person copied.

The Claude API's Compliance API has an endpoint made for this job. Download artifact content exists so that the content of an artifact version can be downloaded for compliance purposes. Kwame names one version by its ID, and the endpoint returns that version's full text content.

He sends `GET /v1/compliance/apps/artifacts/{artifact_version_id}/content` to `https://api.anthropic.com`, putting an ID like `claude_artifact_version_abc123` in place of the braces. A working curl request carries the headers `anthropic-version: 2026-10-21` and `Authorization: Bearer $ANTHROPIC_COMPLIANCE_API_KEY`, where the variable holds his Compliance API key.